**I blocked our server's document tools by name in `toolPolicy`. That keeps Claude away from the server's resources too, right?**

No. In Claude Desktop on 3P, a named entry in a `managedMcpServers` server's `toolPolicy` governs only that tool. Resources, the documents and similar items that Claude can list and read in tasks and chats from version 20.24353.0, answer only to the `"*"` wildcard entry.

To shut them off, set `"*"` to `"blocked"`, then give each tool that Claude may use its own `"ask"` or `"allow"` entry. Make the change before devices update to 20.24353.0 or later. The tool names here are placeholders:

```json
"toolPolicy": {
  "*": "blocked",
  "first_tool_name": "allow",
  "second_tool_name": "ask"
}
```

This pattern doesn't work on a marketplace plugin's own server, where the wildcard `"blocked"` outranks an exact `"allow"`.